If the OAuth install of a Zoom Rivet app fails, the first suspect is a mismatch in the redirect URI or the state store, which User OAuth modules supply as `redirectUri` and `stateStore`. An unsupported receiver mode is the other possible cause. That mapping from symptom to cause is one branch of the "Fast Decision Tree" in the Rivet SDK 5-Minute Preflight Runbook, the `@zoom/rivet` checklist in the partner-built Zoom plugin of Anthropic's `anthropics/knowledge-work-plugins` repository.